**Experienced with Terraform, new to Claude Tag. What's the way to drop a channel and its Bundle attachment from state while both keep working?**

You have two options, and each works for the channel resource and for the Bundle target resource, which attaches a Bundle to a channel or workspace:

- Use a `removed` block.
- Run `terraform state rm` on the resource, and only afterward delete its block.

Order matters with the second option. Deleting a block that's still in state destroys the resource: a Bundle target detaches its Bundle, and a channel is removed from Claude Tag with its sessions and memory unless `deletion_protection` fails the plan.

You can leave `deletion_protection = true` as it is, since it stops neither option. The Claude Tag API is a beta for Claude Enterprise organizations only.